**Starting a shop assistant from existing code**

A specialty tea retailer wants a helper that guides customers to the right blend, plus a second helper for the growers who sell through its site. The lead developer would prefer not to start from a blank repository, and she has not yet decided who will run the infrastructure.

Claude Platform's commerce agent use-case guide fits both concerns. It shows how to build shopping agents and merchant agents from an open-source blueprint. The customer helper is a shopping agent, and the growers' helper is a merchant agent.

The blueprint runs on all three ways of building with Claude: the Messages API, the Claude Agent SDK and Claude Managed Agents. Whichever of those paths she settles on, the blueprint covers it. The guide is at https://platform.claude.com/docs/en/about-claude/use-case-guides/commerce-agents.